`evaluated_at` records when Claude Platform's Compliance API evaluated the security controls in a Security posture response. Evaluation takes place at the time of the request. The value is an RFC 3339 string in UTC at the top level of the response, and that one time holds for every control listed:

```json
"evaluated_at": "2027-02-09T09:00:02.417305Z"
```

The list itself has an entry for most of the organization's security controls, which is not necessarily all of them.